**Command-line and session restrictions across a settings reload**

A rule that only takes permissions away cannot expand what an organization's managed rules grant. For that reason Claude Code continues to honor `--disallowedTools` rules, along with `deny` and `ask` rules of the current session, and a mid-session reload of settings does not clear them. Versions earlier than v2.1.257 behaved differently and lost those rules the first time settings reloaded. The setting under which all of this holds is the managed key `allowManagedPermissionRulesOnly`.